Leah, a student, installed the Claude desktop app in the Linux environment on her Chromebook. When she tries to hand Claude a long task, she is told that the kernel doesn't include the needed virtualization support and that it can't be added manually. She is about to go hunting for a package to install.

The message comes from Cowork, the part of the Claude desktop app for longer agentic work. On Linux (beta), Cowork runs tasks in a virtual machine and needs the device `/dev/vhost-vsock`. It gives this particular report when two conditions hold together: `/dev/vhost-vsock` is missing, and the running kernel has no module directory under `/lib/modules`.

That combination is common on ChromeOS and in container-based Linux environments. It differs from "Cowork requires QEMU", which an `apt install` command resolves; here the gap is in the kernel, and Leah can't add the support by hand.